**Two ways to shut off a Claude model on Amazon Bedrock**

The right AWS rule for blocking a Claude model depends on whether people are already using it. If they are, the admin targets the model's ARN and denies every Bedrock action on it. This kind of control takes effect at the provider rather than inside the app. When the goal is to keep the model blocked from the beginning, a service control policy or IAM policy is used to deny a single action, `bedrock:InvokeModel`.